**`config/mcp-proxy.yaml` and `config/tunnel-client.yaml`**

`config/mcp-proxy.yaml` and `config/tunnel-client.yaml` are the two files that change when a Docker Compose deployment of a Claude Enterprise MCP tunnel gains a route. The first holds the mapping under `routes`, and the second lists the name under `servers`.

```yaml
# config/mcp-proxy.yaml
routes:
  docs: http://docs-mcp.example.corp:8080
```

```yaml
# config/tunnel-client.yaml
servers:
  - name: docs
```

Deployments that use Helm, Argo CD, or `kubectl apply` put the route under `gateway.config.routes` in the chart values instead.